**Q: Where does `sessionStatusLine` go? And why did users get a dialog after we pushed it from our bootstrap server?**

Put the `sessionStatusLine` key, which turns on the status line in Claude Desktop on third-party (3P), in the same configuration source as your organization's other keys. Two sources have their own rules:

- **macOS profile or Windows registry:** write the key's value as a JSON string.
- **Bootstrap server:** the key applies only after the user approves it in a dialog, unless the device trusts the server's values without prompting.

The dialog your users saw is therefore expected. Until a user approves the key, it doesn't apply on that device, and the status line stays off.